**Q: We set our collector via the Enterprise Admin Console and get no prompts from Claude for M365. Why?**

Check what content your settings select. When a custom OpenTelemetry collector is named in an administrator-managed settings document, such as the one the Enterprise Admin Console delivers, Claude for M365 sends it only the kinds of content that document selects. If the document selects none, the collector gets no conversation or tool content.

This differs from a collector set in the claude.ai admin console, in the manifest, in Entra ID claims, or by a bootstrap endpoint. Those receive prompt content and tool inputs and outputs, because that path skips the allowlist filter by design.